**Q: Waiting five minutes per attempt is slow for prompt tuning. What do I edit in Agent Battle, and is there a quicker feedback loop?**

Open `my_agent.py`, find the `AGENT = dict(...)` block, and write the `system` prompt there. The normal loop in Anthropic's Agent Battle workshop is to edit that prompt, re-run `python3 my_agent.py`, and repeat.

For feedback faster than a 5-minute run, add the `--eval` flag:

```bash
python3 my_agent.py --eval
```

This takes about 30–60 seconds. It scores your configuration on a set of single-turn decision probes and tells you which ones it gets wrong. No Minecraft run takes place, so there is no vein luck in the result.